**How to start the retail demo in anthropics/commerce-agents**

The retail example (`examples/retail`, the made-up ACME store) in Anthropic's anthropics/commerce-agents repository runs a storefront agent and a merchant portal agent over one catalog with built-in components only. It is the backend that the repository's SDK consoles and reference MCP servers load by default. There are two ways to start it.

**Option 1: the launcher script.** Choose the command that matches the surface you want:

```bash
python scripts/run_demo.py retail               # API :8000 + storefront :3000
python scripts/run_demo.py retail --merchant     # API :8000 + portal :3100
python scripts/run_demo.py retail --all          # both web apps over one API
```

With no flag you get the API on port 8000 and the storefront on port 3000. Adding `--merchant` swaps the storefront for the portal on port 3100, and `--all` runs both web apps against a single API.

**Option 2: each piece by hand.** First run `npm ci` in `examples/`, which installs the npm workspace. Then start the API and whichever web apps you need:

```bash
uvicorn retail.api.main:app --app-dir examples --reload --port 8000
(cd examples/retail/storefront-web && npm run dev)     # :3000
(cd examples/retail/merchant-web && npm run dev)       # :3100
```

The ports match those of the launcher: 8000 for the API, 3000 for the storefront and 3100 for the portal.

**Before chatting.** Conversation with either agent requires `ANTHROPIC_API_KEY`, placed in the `.env` file at the repository root or set in the environment. Without a key you can still browse the catalog and use the portal's widgets.